An elevator-maintenance firm's Java application never passes its Claude key in code. It supplies the key through the `anthropic.apiKey` system property, and an engineer assumes that a header change in the new SDK release concerns only keys given to a builder.

The system property is covered too. In the Java Anthropic SDK for API version `2026-10-21`, the key is sent as `Authorization: Bearer <key>`, the header `authToken` already uses, when it comes from `apiKey` on the `AnthropicOkHttpClient`, `AnthropicOkHttpClientAsync` or `AnthropicBackend` builders, from `ANTHROPIC_API_KEY`, or from `anthropic.apiKey`.

The other backends see no change. `apiKey` on the `FoundryBackend` builder still goes out as `x-api-key`. On the `AwsBackend`, `BedrockBackend` and `BedrockMantleBackend` builders it was already a bearer token. This firm should therefore update any gateway rule, middleware, log filter or test stub that reads `X-Api-Key` on its requests.